# Design note: the data model behind an EFS status column

Our admin console on Claude Platform will show each customer's standing in Enterprise Frontier Safeguards (EFS), which we offer to customers as a platform. Each customer has a user profile in the Claude API. This note records where the column gets its data and which shortcuts we rejected.

**Source of truth.** The status lives in the profile's `programs.efs` field (`Programs.Efs` in C# and Go) and is returned by `GET /v1/user_profiles/{id}`. We make one retrieval per customer.

**Rejected: filling the column from a list call.** Listing user profiles leaves the field empty: `null` in JSON, `None` in Python and Rust, `nil` in Ruby, and `Optional.empty()` in Java. A console built on list results would show nothing for every customer, approved ones included.

**Rejected: refreshing only recently modified profiles.** An EFS status change doesn't always move `updated_at` (`updatedAt` in Java and PHP, `UpdatedAt` in C# and Go). Sorting by that timestamp can't identify who needs another look.

**Refresh trigger.** We subscribe a webhook endpoint to `user_profile.program_status_updated`. The event signals that a status might have changed. Anthropic sends it, for example, on approval, on withdrawal of approval, when one of the approval's features turns `inactive`, or after we end EFS for a customer. Some changes produce no event, so a scheduled check runs as well.

**Write semantics.** One change can arrive as several events, each with its own top-level `id`, so deduplicating on `id` won't collapse them. An event can also arrive when `programs.efs` looks unchanged. The refresh therefore overwrites the stored value with the retrieved one, and it raises an operator alert only when the two differ.